**A private notice in Slack saying a role doesn't allow Claude Tag**

A Slack user mentions `@Claude` or sends it a DM, gets no work done, and sees a message telling them their role doesn't allow Claude Tag and to ask their admin for access. Nobody else can see that message. It appears in Enterprise organizations that restrict Claude Tag by role, and it means the request was not acted on because the member's roles don't grant the capability called **Claude Tag in Slack**.